Acting on tickets in an eSentire Atlas environment from Claude is covered by a group of six tools. One is named `create_ticket` and another `update_ticket`; `list_tickets` is the listing tool, and three carry a get prefix: `get_ticket`, `get_ticket_comments` and `get_ticket_options`. All six belong to the atlasFindings plugin on the Claude marketplace.